**Q: What does the sweep half of the `eval-audit-and-sweep` skill measure, and what do I have at the end?**

The instructions are in `references/sweep.md`, part of the Claude Code skill from Anthropic's "Picking the Right Model" workshop at Code with Claude. That file describes how to wrap any eval in a model x thinking x effort grid, where each cell is one combination of a model, an extended thinking setting and an effort setting. Every cell is instrumented for pass rate, cost and latency. The outputs are three comparison plots and a one-sentence recommendation.